**Minimum fields for a row in the hillclimb `examples` array?**

Three are required. In the hillclimb state schema (v2), each row of the eval set in `state.json` is an `Example`, and it needs `id` (a string), `prompt` (a string) and `results`. The `results` object maps each variant id to an array of `RepResult` entries, one per repetition, and that array may be empty for a variant.

```json
{
  "id": "case-1",
  "prompt": "Write a haiku about autumn.",
  "results": {
    "baseline": [{ "scores": { "quality": 7 } }],
    "v1": []
  }
}
```

Here `v1` has no reps yet, which is valid. The optional fields are `split`, `tags`, `meta` and `attachments`. The report renderer shows what is present and hides what is absent.